Suppose a custodian's statement contains a long paragraph of planted instructions. A backend developer studying a ledger-matching agent asks what limits the component that opened the file when it passes its findings to the rest of the system.

The limit is the output format. In the GL Reconciler managed-agent template from Anthropic's anthropics/financial-services repository, the `reader` is the tier that opens untrusted counterparty and custodian statements. It returns JSON only, and that JSON has two restrictions: it is capped in length, and it is validated against a schema. The validation is performed by `scripts/validate.py`, which is the file for the developer to read. This restriction is one part of a structure intended to keep a payload in an outsider's document from reaching a shell, a write tool or a firm system.